# Briefing: What a DCF Produces Under the Initiating-Coverage Skill

**Document.** `valuation-methodologies.md` is a reference file for the initiating-coverage skill, found in the equity-research vertical plugin of Anthropic's financial-services GitHub repository. Besides Discounted Cash Flow (DCF), it treats Trading Comparables and Precedent Transactions, which complete the three primary equity research methodologies, and it has a part on Valuation Reconciliation.

**Premise.** Under DCF, a company is worth the present value (PV) of its projected future cash flows. Because the method is grounded in fundamental value creation, the file describes it as the one considered most theoretically sound.

**Output.** Projected free cash flow (FCF) and the terminal value are discounted at the weighted average cost of capital (WACC): `PV = Σ [FCFt / (1 + WACC)^t] + [Terminal Value / (1 + WACC)^n]`. The result is then carried down to a share price:

```
Enterprise Value = PV of Projected FCF + PV of Terminal Value
Less: Net Debt (Total Debt - Cash)
Plus: Non-operating Assets
Less: Minority Interest
Less: Preferred Stock
= Equity Value

Price Per Share = Equity Value / Diluted Shares Outstanding
```

**Required testing.** The file says always to perform sensitivity analysis on key variables. WACC is set against the terminal growth rate in a two-way table, revenue growth is run in Base, Bull and Bear cases, and margins are varied through operating leverage scenarios. The terminal multiple is tested too, if the exit multiple method was used.

**Status of the work.** The repository's README states that its agents draft analyst work product for review by a qualified professional and do not make investment recommendations.